A shift supervisor running setup doesn't know the plant's labor rate offhand and worries that the interview will stall. The `onboarding` skill of the Claude for Manufacturing plugin expects "I'd have to ask" throughout its commercial rates questions and counts it as a complete answer. Claude records a marked placeholder together with its assumption, and adds the item to the gaps list, which tracks what is still missing. That entry names the rate and never shows its value.

When the supervisor later gets the real number from finance and says something like "update our labour rate", the rate becomes confirmed and drops off the gaps list. The same handling applies to burden rate, margin rules and downtime cost per hour.